**Q: My MCP webhook subscription got suspended while our endpoint was broken. It's fixed now. Do I have to delete it and start over, and what happens if I do nothing?**

Just refresh it. In SEP-3415, the MCP Events Extension (created 2026-10-05, Final), a successful refresh, meaning another `events/subscribe` call for the same subscription, sets `active: true`, and the server resumes retrying pending events.

Doing nothing has different outcomes. A subscription with a finite TTL (its granted lifetime) expires at that TTL if the client never refreshes. A no-expiry subscription, granted with `refreshBefore: null`, lacks that backstop. The server MAY drop it after sustained delivery failure, and SHOULD attempt a `terminated` envelope when it does. That envelope is a webhook body with `"type":"terminated"`, meaning the subscription no longer exists on the server.